**Q: Where do the labeled options go for a titled multi-select in SEP-1330's meta-schema: under `items` or at the top?**

At the top level. The meta-schema proposed by SEP-1330, the Model Context Protocol (MCP) elicitation enum proposal created on 2025-08-11, defines `TitledMultiSelectEnumSchema` (several choices from values with display names) with this requirement:

```json
"required": ["type", "anyOf"]
```

Here `type` is the constant `"array"` and `anyOf` sits beside it. Optional string `title` and `description` are allowed, and `additionalProperties` is `false`. The proposal is not uniform on this point: its example of a titled multi-select nests `anyOf` inside `items`, and its TypeScript type nests `oneOf` inside `items`. SEP-1330 is Final and preserved as a historical record, so use the current MCP specification to decide which shape to implement.